Raj has just started using Claude Code on his team's mobile app repository. A colleague tells him to "put that option in your settings," and he realizes there are several candidate files.

Every Claude Code settings key has a scope, which names the files that the key can go in:

- `User` is `~/.claude/settings.json`.
- `Project` is `.claude/settings.json`.
- `Local` is `.claude/settings.local.json`.
- `Managed` is what his organization deploys.
- `Any file` means all four of these.

Raj should look up the scope of the key before he edits anything. For example, `autoMemoryEnabled` has the scope `Any file`, so he can place it in his user, project or local file. A key such as `allowManagedHooksOnly` has the scope `Managed`, so it belongs only in the settings his organization deploys.